**Every time I take on a new client I collect their details, copy them into another app and chase a signed agreement. Can Claude's Paperform plugin set up that whole sequence?**

That sequence is what the `client-onboarding` skill in the Paperform plugin for Claude is described as setting up. The plugin's marketplace listing says it creates a client onboarding flow across Paperform, Stepper and Papersign. The flow has three parts. First comes an intake form. Second is a workflow that records each new client in another app. Third is an agreement sent for signature. Those parts line up with your three chores: gathering details, entering them elsewhere and getting the agreement out to be signed.